**What selects Amazon Bedrock in `ant`**

`ANTHROPIC_BEDROCK_REGION` and its flag form, `--bedrock-region`, are the only two settings that make `ant`, the official Claude Platform CLI, use Amazon Bedrock. The general AWS variables `AWS_REGION`, `AWS_PROFILE` and `AWS_BEARER_TOKEN_BEDROCK` do not select Bedrock on their own. AWS machines set those three for other tools, so `ant` does not treat their presence as a request to use Bedrock.